To avoid repeating Console steps, a contractor for a ticket-resale marketplace has started writing a browser-automation script that logs in, opens the encryption settings, pastes an AWS KMS key ARN and clicks through each dialog.

The script isn't needed. For customer-managed encryption keys (CMEK), where Claude data is encrypted under a key you hold, Claude Platform lets you script the add-and-attach part of the setup with the Admin API as an alternative to the Claude Console. The AWS half can be scripted too, with `aws kms create-key`, whose output gives the ARN in `KeyMetadata.Arn`.

Automation doesn't soften the consequences. Once the key is attached to a workspace, it can't be removed or swapped, and deleting it leaves the protected data unrecoverable by Anthropic. The script should double-check its ARN and target workspace before attaching.